With AWS credentials in hand, you can read a Managed Agents thread by signing the request with `--aws-sigv4` and `--user`, adding `x-amz-security-token` and `anthropic-workspace-id`, and putting your region in both the URL and the signing string:

```bash
curl https://aws-external-anthropic.$AWS_REGION.api.aws/v1/sessions/$SESSION_ID/threads/$THREAD_ID \
    -H 'anthropic-version: 2026-10-21' \
    -H 'anthropic-beta: managed-agents-2026-04-01' \
    --aws-sigv4 "aws:amz:$AWS_REGION:aws-external-anthropic" \
    --user "$AWS_ACCESS_KEY_ID:$AWS_SECRET_ACCESS_KEY" \
    -H "x-amz-security-token: $AWS_SESSION_TOKEN" \
    -H "anthropic-workspace-id: $ANTHROPIC_AWS_WORKSPACE_ID"
```

This is the Claude Platform on AWS form of the beta Get Session Thread call.